Error dashboards for a freight-quoting agent show nothing unusual since its move to Claude Fable 5.2, yet nobody can say whether earlier reasoning survives across turns. Buried in the HTTP wrapper is a fallback: after a 400, it drops the `thinking` blocks, resends, and logs nothing.

An audit for preserved thinking (the Claude API's check that replayed reasoning matches the conversation that produced it) looks for exactly this: code that retries a 400 by stripping thinking blocks without recording that it did. The retry is itself a hidden edit. It can also weaken the evidence, because when `prefix_diff.py` prints `replayed thinking blocks in the later request: N` with N at 0, there was no block to check and the pair proves nothing. That result is common in harnesses that strip thinking. The developer should record each such retry and confirm the cause with the pair diff or the API's response.